Tomasz has just obtained a Claude API key and wants to try a question-answering experiment on his woodworking notes with LlamaIndex in Python. He looks at the line that creates the model, sees only a model name in it, and can't tell where his key is supposed to go.

In the Claude Cookbook notebook "RAG pipeline with LlamaIndex" (March 1, 2024), the key isn't passed on that line. It is placed in an environment variable named `ANTHROPIC_API_KEY`, in a cell that comes before the model setup:

```python
import os
os.environ["ANTHROPIC_API_KEY"] = "YOUR Claude API KEY"
```

Tomasz replaces the placeholder text with his own key. The notebook then creates the Claude Opus 5.5 model with no key argument:

```python
from llama_index.llms.anthropic import Anthropic
llm = Anthropic(model="claude-opus-5-5")
```

He keeps the same order as the notebook, setting the variable first and building the model afterwards.